**Q: We usually cache signing keys for a day. Is that fine for the key set of a self-hosted Claude Managed Agents deployment?**

A day is far too long. Keep a fetched key set for 5 minutes at most. As the authorization server's administrator, get two things from the deployment's operator: the deployment's issuer URL and the key set at its `jwks_uri`. Trust both for workload authorization grants, the JWTs that the deployment signs and trades for access tokens. If you paste the key set into your configuration rather than fetching it, replace it at once with each whole new set. A registered client that holds a pasted copy needs the same replacement, so update it there too.